Tasks that Claude helps a team set, such as post-meeting action items or leads to call, still need someone to carry them out. A partner statement on Claude for Small Business says the monday.com connector handles this by putting each item on a board with context, assigning the right owner, and tracking progress. For a single question that spans stalling deals, overdue invoices, and tickets needing a reply, a separate partner statement points to Zoho CRM, Zoho Books, and Zoho Desk, which together supply one answer.